**Q: My team wants to hand Claude tasks together from Slack and all watch progress. Do we want a Claude Code project for that?**

Claude Tag fits that better. Claude Tag is Claude inside your team's Slack channels, available on Team and Enterprise plans. Any member of a channel can give it work, the whole channel can see and steer what it does, and it relies on connections that an admin configured for that channel.

A Claude Code project (Projects, in public beta) is personal. You are the one who assigns its work, it acts through your own GitHub access and your own connectors, and it belongs to one user, so it can't be shared. Choose a project when you want Claude to coordinate your own stream of tasks.